**A blocked host still got software installed**

Priya runs a university robotics lab's Linux servers. She blocked coding sessions on machines without a working sandbox, then found Claude Code installed on a machine that had turned a student away.

In a Claude Desktop SSH remote session, Claude Code runs on the host. Priya had set `sshHostSandboxUnavailable` to `refuse` in Claude Desktop's configuration, which stops Code sessions over SSH where the sandbox from the policy can't start. Claude Code makes that check on the host and exits if the sandbox isn't available.

The refusal doesn't leave the host untouched. Claude Desktop still connects to a refused host and installs Claude Code there. MCP servers and `SessionStart` hooks can also run before Claude Code exits. Priya should use `refuse` to stop such sessions, but she can't count on it to keep everything on the host inside the sandbox.